**If a contract triggers two review skills in the commercial-legal plugin, do I get two memos? And what happens to issues above my sign-off level?**

You get one memo. The `/commercial-legal:review` skill in Anthropic's claude-for-legal repository tells Claude to follow each review skill's workflow fully and, when several apply, to run them in sequence and integrate the output into a single memo instead of separate ones. After that comes an escalation check. The plugin's playbook file, `~/.claude/plugins/config/claude-for-legal/commercial-legal/CLAUDE.md`, holds a matrix used to judge the reviewer's authority. If any issue exceeds that authority, the skill invokes escalation-flagger, another skill, to route the issue and draft the ask.